A data manager needs to know whether his team will have to produce tables showing each enrolled person's results at every visit, or only group summaries. He asks the protocol writer where that decision gets recorded.

It goes in Section 9.4.8, Tabulation of Individual Participant Data, of the NIH/FDA clinical protocol template bundled with the clinical-trial-protocol skill in Anthropic's anthropics/healthcare GitHub repository. The instruction is a single line: "State whether individual participant data will be listed by measure and time point." The template asks the protocol to state the decision without saying which way it should go. The writer replaces the `<Insert text>` placeholder with a statement that such listings will or will not be produced, then deletes the italic instruction, since the template says instructional text is removed from the finished protocol.